**Q: Can I force polling for one MCP event subscription, or am I stuck with whatever the SDK picks?**

You can override it per subscription. The illustrative Python client SDK in SEP-3415 (MCP Events extension, created 2026-10-05, non-normative guidance) takes a `delivery` argument on `subscribe`:

```python
# Force poll
sub = await client.subscribe("email.received", arguments={...}, delivery="poll")

# Force push
sub = await client.subscribe("email.received", arguments={...}, delivery="push")

# Force webhook
sub = await client.subscribe("incident.created", arguments={...}, delivery="webhook")
```

Forcing a mode can fail. With `delivery="push"`, you get an error if the server does not support push. With `delivery="webhook"`, you get an error if your client has no `WebhookConfig` set or if the server does not support webhooks. Without the argument, the SDK chooses automatically, preferring webhook, then push, then poll.